HTTP 403 on a Compliance API content or directory endpoint, when the call uses a Console Admin API key, signals a missing scope. The error names the scope that the endpoint family requires, for example `read:compliance_user_data` for chats and files or `read:compliance_org_data` for roles and groups. Only a Compliance Access Key created in claude.ai can carry these scopes, so the remedy is to create one. A standalone Claude Console organization (no parent organization) cannot, which leaves the content endpoints unavailable to it.